The Meeting SDK triage intake in the Zoom plugin for Claude asks for the developer's signature generation code, which it marks as server-side, as one of the inputs to copy and paste with secrets redacted. Together with that code it requests the payload fields used in the signature. The fields it names are `mn`, `role`, `iat`, `exp` and `tokenExp`.